**Q: Can someone walk me through how an MCP tool asked the user for more input before Multi Round-Trip Requests came along?**

The Model Context Protocol proposal SEP-2322 (created 2026-02-03) describes the earlier elicitation workflow like this:

1. The client sent a tool call request, which reached one server instance.
2. That instance opened an SSE stream and sent the elicitation request on it.
3. The client sent the elicitation response as a separate request.
4. The original instance had to discover that response, even when it was delivered to another instance.
5. The original instance sent the tool call result on the SSE stream it had opened in step 2.

Multi Round-Trip Requests replaces this approach, which is a breaking change.